**Q: Someone told me a Claude agent on Managed Agents can clone itself. What does a clone get, and what does it lose?**

The mechanism is the roster entry `{"type": "self"}`, placed in the agent's `multiagent` block in Claude Managed Agents (beta). With it, the coordinator, meaning the agent that delegates, can spawn copies of itself, give each a self-contained sub-task, and combine the reports they send back.

A copy has the same model, the same system prompt and the same tools as the coordinator. It loses exactly one thing: the ability to delegate further. Each copy works in its own thread, a context-isolated event stream with a fresh context window, while sharing the session's container and filesystem with the coordinator.